**Where did the unfinished paragraph go?**

A Claude Messages API response is cut off, yet its `content` holds no trace of the block that was being written. A loop that concatenates text over manual continuation requests works only with what `content` supplies, so its final output can be missing text. This omission of the incomplete block is expected when the request has enabled Resumable Messages, which are in beta. The remedy is to drop the manual stitching for those requests and follow the Resumable Messages steps for resuming a turn.